**Worked Example: Matching Payables Questions to BILL's Tools in Claude**

Consider an accountant who has connected BILL to Claude and wants to review what the company owes. According to BILL's Claude marketplace listing, the integration lets Claude search bills, payments, invoices and card transactions, and summarize what is due, outstanding or trending. This example pairs the accountant's questions with the payables tools whose names fit them.

The accountant's first question is which bills are due. Summarizing what is due falls within the listing's description, and `payables_list_bills` is the tool named for listing bills. For a closer look at a single bill, the matching name is `payables_get_bill`.

Payments come next. The pair `payables_list_payments` and `payables_get_payment` mirrors the pair for bills. If the accountant is starting from a payment confirmation, the tool named for that case is `payables_find_payment_by_confirmation`. A final question about bills that repeat points to `payables_list_recurring_bill_templates`, which completes the six payables tools.

Suppose the accountant then wants to edit one of the bills. The BILL integration does not cover that step, because its access is read-only.

A second limit appears if a colleague asks the same questions from their own sign-in. The integration runs as each signed-in user, carrying over the data, access and permissions that the person has in BILL. A colleague whose BILL permissions are narrower than the accountant's would be working within those narrower permissions in Claude as well.